A marketing analyst named Jun can't add Linear to Claude himself, so he messages an admin and waits. Connector requests replace that side channel. Users who can't add a connector (a link that lets Claude access a service) can open its page in the Connectors Directory and select "Request," which asks an owner to add it.

The default depends on the plan. On Team plans, connector requests are on by default. On Enterprise plans, which Jun's company uses, they are off by default, and nothing changes until an Owner turns on "Let members request connectors." The admin Jun messaged may be unable to help directly: only Owners and Primary Owners can change that setting, while other admins can see it but can't change it.